A product manager at a fintech startup is sketching a chat feature for investors. A user uploads a company's financial report and types "What risks does this company face?" She needs to explain to her team what should happen between that question and Claude's reply, without sending the full report each time.

The flow she wants is Retrieval Augmented Generation (RAG). Beforehand, the report is split into smaller chunks, with sections such as "Risk Factors", "Auditor's Report" and "Market Data". When the question about risks arrives, the application searches through the chunks, finds the one about "Risk Factors", and includes only that section in the prompt to Claude.

Her team should note one caution: the selected chunk might not contain all the context Claude needs, since related material can sit in another section of the report.